**Q: How does my Claude Code hook script know what happened? Where does the input come from?**

Claude Code hands it JSON. When a hook event fires and the hook's matcher (the filter that decides whether it applies) matches, Claude Code passes JSON context about the event to your handler. A command hook receives that JSON on stdin, while an HTTP hook receives it as the body of a POST request.

A Bash handler for `PreToolUse` on the Bash tool can pull the command out of stdin with `jq`, which must be installed and on your `PATH`:

```bash
COMMAND=$(jq -er '.tool_input.command // ""')
```

After inspecting the input, the handler can take action and may return a decision. The decision is optional.